**Full tool list for the Cloze MCP Server?**

The Cloze MCP Server, listed in the Claude Marketplace as Cloze MCP for Cloze Relationship Management, provides 20 tools. In alphabetical order they are `about_me`, `add_note`, `add_todo`, `full_content`, `person_add`, `person_change`, `person_count`, `person_find`, `person_find_steps`, `person_tags`, `person_views`, `project_add`, `project_change`, `project_count`, `project_find`, `project_find_steps`, `project_tags`, `project_views`, `save_draft` and `timeline`.

Sorting them by name makes the total easier to remember. Seven tools start with `person_`, another seven start with `project_`, and the remaining six carry neither prefix, which brings the count to 20.